`CLAUDE_CODE_OAUTH_TOKEN`, the environment variable that carries an OAuth access token for claude.ai authentication, stays in force for an entire Claude Code session unless the user runs `/login`. Replacing an expired token therefore takes two steps: generate a new one with `claude setup-token`, then restart Claude Code with the new value set. The variable is ignored in project and local settings.

```bash
claude setup-token
export CLAUDE_CODE_OAUTH_TOKEN="your-new-access-token"
claude
```